To see how a request that ran on several Claude models was billed, look at the API response, which is where the charges for its attempts are reported. Take a request whose `fallbacks` list names two models: if a safety classifier refuses the original run and the first entry, three attempts happen, and pricing is defined for each one. Token counting doesn't accept `fallbacks`, so an advance count needs each model's own ID. These rules belong to server-side fallback pricing, part of the Claude API's server-side fallback beta (`server-side-fallback-2026-07-01`).